# How to log tool calls before and after they run in a Claude Code mod

A hook is a function that a Claude Code mod registers with `on` so that it runs on a named event. These steps build a JavaScript hook on `tool.call` that writes to the transcript without altering anything.

**1. Write the handler signature.** The handler takes the mods API as `$`, the event as `e`, and the next handler as `next`, in that order. For `tool.call`, `e.tool` holds the tool's name.

**2. To log before the tool runs,** do the work first and then return `next(e)`, which passes the event along unchanged.

```javascript
on('tool.call', async ($, e, next) => {
  $.ui.log('Claude is about to use ' + e.tool)
  return next(e)
})
```

The message shows up as a dim transcript line prefixed with your plugin's name, for example `my-mod: Claude is about to use Bash`.

**3. To log after the tool runs instead,** replace that hook with one that awaits `next(e)`, keeps what it resolved to, does the work and returns the saved value.

```javascript
on('tool.call', async ($, e, next) => {
  const result = await next(e)
  $.ui.log(e.tool + ' finished')
  return result
})
```

The line now appears once each tool has finished.

**4. Check the return value.** Both versions give back exactly what `next(e)` resolved to, so Claude reads the same result in either case, and it is the result Claude would have read with no hook at all. The only thing that differs is whether your code sits ahead of the call to `next` or behind it.